Detection coverage rose by 90%, according to an Anthropic customer case study, when detections specific to each customer's environment were built and tuned automatically starting on day one. That figure belongs to Artemis, a North American cybersecurity startup whose protection platform for enterprise security teams uses Claude as the reasoning behind its security agents.